Priya maintains an internal inventory of the documents stored in her company's Claude projects. Her nightly script downloads every document in full, keeps the filename, size and creation date, and throws the text away. The job moves far more data than the inventory needs.

The Claude API has a compliance endpoint for this case, named Get project document metadata. A request to `GET /v1/compliance/apps/projects/documents/{document_id}/metadata` returns the metadata for one project document and leaves out the content body. The response includes `filename`, `size_bytes` and `created_at`, which are the values Priya was keeping.

```bash
curl https://api.anthropic.com/v1/compliance/apps/projects/documents/$DOCUMENT_ID/metadata \
    -H 'anthropic-version: 2026-10-21' \
    -H "Authorization: Bearer $ANTHROPIC_COMPLIANCE_API_KEY"
```

She sets `DOCUMENT_ID` to each document's ID in turn and stores the JSON that comes back, with no document text to discard.